One configuration file, `~/.claude/plugins/config/claude-for-legal/employment-legal/CLAUDE.md`, supplies three things for investigation work: the work-product header under `## Outputs`, the escalation table, and any investigation protocols noted. The header varies with the user's role, described under `## Who's using this`, and it must appear at the top of each file, log, memo and summary. The skill that draws on the file this way is internal-investigation, in the employment-legal plugin of Anthropic's claude-for-legal repository.